**Bringing an existing tunnel certificate under Terraform**

A CA certificate that is already attached to a tunnel can be imported with the Anthropic Terraform provider. Two identifiers are needed, the tunnel's and the certificate's, written together as `<tunnel_id>/<certificate_id>`. Passing that combined ID to `terraform import` associates the existing certificate with an `anthropic_beta_tunnel_certificate` resource, as in this example:

```shell
terraform import anthropic_beta_tunnel_certificate.example_beta_tunnel_certificate '<tunnel_id>/<certificate_id>'
```